Raj inherited the model of a valve body that has been in production for years. He assumes that typing a new number for its wall will reshape the part, and he plans a large automated batch on that assumption.

The design-space-explore skill in the Claude for Manufacturing plugin warns about exactly this. A parametric CAD model is built from driving dimensions: change a parameter such as `wall_thickness` and the geometry regenerates. According to the skill, many real production models are not properly parametric, and automated variant generation on such a model will not work. The skill calls this "the single biggest practical risk in the skill." That is why it reads the parameter set of the model open in Autodesk Fusion first and checks what actually drives geometry. Raj's batch depends on the valve body's wall being a driving dimension.